**offer-to-template**

offer-to-template is a skill included in the itinovo CRM plugin from the Claude marketplace. It turns an offer the agency sold before, such as a quote in Word or PDF or an old programme, into a reusable template in itinovo, a CRM for travel agencies, tour operators and DMCs. It can also start from the programme of a tour operator the agency works with. The template is laid out day by day, with its services.